**Q: Upgraded my Claude plan to Max on Android through Google Play and got billed the whole price. I expected to pay only the difference. Is this a billing error?**

It isn't an error. For Claude subscriptions bought through Google Play, you're charged the full price of the new plan at the moment you upgrade. What you had left on the earlier plan isn't thrown away: its unused value is converted into extra days on your new plan. As a result, your renewal date lands a few days later than a full month from the upgrade.